Emailing and messaging the agent from more of the platforms people already use was still under development as of December 10, 2026. Anthropic said on that date that it was working to add this ability to Claude Duet, its proactive agent for work. At the time of the statement, users reached Claude Duet through the iOS, Android, or Mac app or at claude.ai/duet.